When an executive stakeholder or a new champion (an internal advocate at the account) is attending a meeting, that fact belongs at the top of the rep's weekly brief. The same holds when a champion recently changed jobs, when the account shows competitive signals, or when there are expansion signals worth raising in the call. These items are among the week overview priorities that Claude is given in the briefing guide for the Common Room plugin's weekly-prep-brief skill.